**Q: I've already got the JWT I use to initialize the Zoom Meeting SDK in my React Native app. `startMeeting` asks for a `zoomAccessToken`, and I figured that's just the same JWT under another name. Is it?**

No, it is a different token type. The Zoom plugin in Anthropic's knowledge-work-plugins GitHub repository (`partner-built/zoom-plugin`) documents that, in the Meeting SDK React Native wrapper, the `zoomAccessToken` passed to `startMeeting` is a ZAK token. The ZAK token is the one used for starting a meeting as the host. Your JWT is the Meeting SDK JWT, which belongs in `jwtToken` on `initSDK` and handles SDK authorization. The plugin writes the host's call like this:

```
startMeeting(zoomAccessToken=ZAK, meetingNumber)
```